**Staff are getting `AADSTS65001` when they connect Microsoft 365 in Claude Desktop. Does each person have to approve something?**

They shouldn't have to. Members see that Entra error until admin consent has been granted for the Microsoft 365 connector's app in Claude for Government. On tenants where members may approve permissions themselves, the missing step shows up as a consent prompt for each member instead.

Have someone with the **Cloud Application Administrator**, **Application Administrator**, or **Global Administrator** role open the app's **API permissions** page in Microsoft Entra, select **Grant admin consent for {your tenant name}**, and confirm. One approval covers every member of your Microsoft tenant, so nobody is asked to approve those permissions again at sign-in.